Leftovers can linger once a Claude Enterprise MCP tunnel's Helm install has lost its Secrets, and `kubectl -n mcp-tunnel get pods,secrets` exposes them. Renewal pods remaining on Argo CD are acceptable. A failed setup Job or its pods should be cleared together with the Job's objects:

```bash
kubectl delete job,sa,role,rolebinding,netpol -n mcp-tunnel \
  --field-selector metadata.name=mcp-tunnel-setup
```

An object that persists under Argo CD needs a finalizer taken off, which `kubectl edit` can do. The one to remove is `argocd.argoproj.io/hook-finalizer`.